**Q: I stopped a review halfway through in the prior-auth-review-skill from Anthropic's anthropics/healthcare repo. Do I lose that work when I launch it again?**

Not necessarily. On startup, the skill tells Claude to check whether `waypoints/assessment.json`, the saved output of the intake step, already exists. If the file is there and its status is not "assessment_complete", Claude offers to resume:

```
Found incomplete PA request: [Request ID]
Resume this request? (Y/N): ___
```

Answering Y loads the assessment and continues to Subskill 2, Decision & Notification. Answering N archives the old assessment and starts a new prior authorization (PA) request. When the file does not exist at all, the review begins at Subskill 1, Intake & Assessment.